**Q: I found `examples/support-desk/app/prompts/diagnostics.md` in Anthropic's single-agent-loop-kit repo. It looks like a tidy little prompt, so I assume it's a reference I can copy into my own support bot?**

No, don't copy it. That file is the prompt for the device diagnostics specialist in the Tamberwick Home support desk example, and Tamberwick Home is a made-up company. It lives in `app/`, which is the "before" system: a router plus six subagents, each with its own prompt, tools and context. The example's README says that `app/` is there to be audited, with its gaps left in, and that you should not copy it as a starting point. Read the prompt as material to audit with the kit.